A pet-adoption site classifies each incoming inquiry against a long, unchanging breed guide. Its developer marked the visitor's message as the point to reuse from, and every call now stores something new while none reads anything back.

In Claude API prompt caching, a cache write happens only at the block marked with `cache_control`. Marking any block is safe, but one that changes on every request, such as a timestamp or incoming message, writes a fresh entry each time and never hits. Move the marker to the last block that stays identical. This Python SDK call does so:

```python
response = client.messages.create(
    model="claude-opus-5-6",
    max_tokens=1024,
    system=[
        {
            "type": "text",
            "text": breed_guide,
            "cache_control": {"type": "ephemeral"},
        }
    ],
    messages=[{"role": "user", "content": inquiry}],
)
```

Every later request reads that same entry. In most cases one breakpoint at the end of the static content is sufficient.